**Is Claude in Microsoft Foundry still a preview, or has it gone GA?**

It has gone GA, meaning general availability. Anthropic's changelog entry titled "Claude in Microsoft Foundry is now generally available" announced that Claude models are generally available in Microsoft Foundry, hosted on Azure. The entry applies to API accounts and summarizes the release this way: "Claude models now run hosted on Azure, with Azure authentication, billing, and governance, and a US data zone." The earlier Foundry preview carries on under a different name, the hosted on Anthropic option, while the generally available release is the one that is hosted on Azure.